A QA lead at a travel startup has found a handful of old test sets for the company's multi-agent assistant and needs one place to say what each is good for. The `skill/templates/PLAN.md` template in Anthropic's single-agent-loop-kit has an Evals section for this, filled in during step 1, the kit's measuring step. It opens with a table:

```
| Eval | What it measures | What to do with it |
| --- | --- | --- |
```

Below it she writes the main metric, the gaps noticed, and the chains with no task, which come from `chain_coverage.py`. The inventory matters because the kit scores every change on the same eval before and after, and a subagent only goes away when the numbers say its replacement holds.